# Decision guide: limiting the other company's use of Claude Tag

In a Slack Connect channel (one your Slack workspace shares with another company) where Claude Tag is on, the other company's people can mention `@Claude` or reply in a thread Claude is part of, and Claude answers them. Whatever Claude posts is readable by everyone in the channel, on both sides. The control that narrows this depends on your plan.

**Enterprise plan: use the role toggle.** An Owner goes to **Claude's access > Channels > Slack**, opens the **Advanced** tab, and turns on **Restrict to roles with Claude Tag access**.

* Someone from the other company who mentions `@Claude` to start a conversation gets a message only they can see.
* In an existing thread, Claude declines their request.
* The cost: the toggle covers channels and DMs alike, so members of your own workspace lose access unless their role grants **Claude Tag in Slack**.

**Team plan: use the guest setting.** The Team toggle, **Restrict to your organization**, doesn't always require sign-in in Slack Connect channels, whether the person is from the other company or yours. Turn Claude off in those channels instead.

* Under **Claude's access > Channels**, open the **Slack** page, and on its **Advanced** tab set **How should Claude work in channels with guests** to **Restrict**.
* Repeat on every workspace's or channel's page that has its own value.
* The cost: Claude also stops replying in the channels with guests that those pages cover.

The two routes end differently. On Enterprise, members with the right role can still use Claude in the shared channel. On Team, Claude stops answering there for everyone.